**Do I have to paste my repo skills into the system prompt so a Claude Managed Agents agent knows they exist?**

There's no need. When a cloud sandbox session in Managed Agents (beta) starts with a GitHub repository mounted through a `github_repository` resource, the platform scans the root `.claude/skills` directory. The agent sees three things about every discovered skill: its name, its description and its path in the sandbox. The rest is read on demand. Once a task matches a skill, the agent reads that skill's `SKILL.md` file along with any scripts or resources bundled with it. All of that content functions as agent instructions and gets no review step, so mount only repositories you trust.